**A `passthrough` user profile ID within one conversation**

A `passthrough` user profile on the Claude API represents an end customer, such as a company that buys API access from you. Its ID belongs on every request in a conversation. Switching between it and any other ID, or no ID, can make the API drop earlier thinking blocks, as it does blocks from another account. The model, such as `claude-opus-5-6` below, then answers without that reasoning. In the Python SDK, reuse the same `profile_id` each turn:

```python
client = anthropic.Anthropic()

message = client.messages.create(
    model="claude-opus-5-6",
    max_tokens=1024,
    messages=[{"role": "user", "content": "Hello, Claude"}],
    user_profile_id=profile_id,
)
```